**Troubleshooting MCP Tunnels: match the symptom to the component**

MCP Tunnels (private beta) carries Claude's requests into a private network through cloudflared, Cloudflare's outbound-only tunnel agent, and the MCP Gateway, which terminates the inner TLS layer and forwards requests to MCP servers.

**The tunnel does not connect.** Read the cloudflared logs. The common causes are an invalid tunnel token and a firewall that blocks outbound port 7844, TCP or UDP, to Cloudflare's edge. Verify that the host can reach 198.41.192.0/19 and 2606:4700:a0::/44.

**cloudflared logs "failed to sufficiently increase receive buffer size".** This message concerns QUIC transport tuning. The quic-go UDP buffer documentation explains the adjustment.

**The TLS handshake fails.** Check four things:

1. The server certificate is still within its 90-day validity.
2. Its subject alternative name (SAN) matches `*.<tunnel-domain>`.
3. The CA certificate is registered with Anthropic via the API.
4. On Docker Compose, UID 65532 can read the certificate files.

Renewal should happen before the certificate expires. On Compose the command is:

```shell
docker compose run --rm setup renew-cert --output=dir:/data
```

The gateway polls the certificate file every 30 seconds and loads the changed file automatically.

**The gateway logs "IP validation failed".** An upstream server's hostname resolved to an address outside `allowed_ips`, the list of CIDR ranges that the gateway may connect to. Find out which address it resolved to:

```shell
dig +short docs-mcp.internal
```

When the address is legitimate, update `allowed_ips` in the gateway config so that it includes the correct range.